**My Claude API code sets `budget_tokens` for hard prompts and disables thinking for easy ones. Can I point it at Opus 5.5 unchanged?**

No, both kinds of request will fail. On Claude Fable 5.2, Opus 5.5 and Fable 5.1, thinking (Claude reasoning through a problem before it responds) is always on at every effort level, and that includes the Claude API. These three models return an error for requests that set thinking to `disabled`. They also return an error for requests that set a manual thinking budget with `budget_tokens`.

Use adaptive thinking instead, and set the effort level, which controls how much thinking Claude applies to a response. Remove the manual budget and the `disabled` setting from requests that go to these models.